**Passing a search hit to Claude in the Messages API**

When you have a search hit to include in a Claude Messages API request, three things describe it: its text, its source and its title. The text must be an array of text blocks in `content`, while `source` and `title` are plain strings. You may add a `citations` configuration or `cache_control`, though neither is needed. The block that holds all this has `type: "search_result"`.

```json
{
  "type": "search_result",
  "content": [{"type": "text", "text": "Restart the router first."}],
  "source": "support-articles/wifi",
  "title": "Fixing Wi-Fi drops"
}
```